**Section 8.3.7 Reporting Events to Participants in Anthropic's clinical trial protocol skill**

Section 8.3.7 of Anthropic's clinical trial protocol skill says when participants are informed: when new safety information may affect risk/benefit or willingness to participate, when a Suspected Unexpected Serious Adverse Reaction (SUSAR) occurs at this or another site, and when the protocol is amended to address new risks. The investigator provides a written summary, allows questions and documents the notification. If new risks are identified, the consent form is amended and sent to the institutional review board (IRB) for approval, and currently enrolled participants are re-consented. Participants always keep the right to withdraw.